Is Claude Cowork being adopted as widely as Chat or Claude Code, and which tools do its users actually reach for? Daily, weekly, and monthly active user counts (DAU, WAU, MAU) for the three products answer the first question, and a count of Cowork sessions per skill or connector answers the second. An Enterprise plan organization gets them from the org-wide summaries and the skill and connector rankings of the Claude Enterprise Analytics API.